A Claude skill suits an approach that a user has refined through experience and keeps explaining to Claude. A weekly team update skill structures updates as wins, blockers and priorities. A customer feedback analysis skill categorizes responses, identifies patterns and surfaces priority requests. A sales call prep skill researches accounts, summarizes recent interactions and generates talking points. A research synthesis skill evaluates sources, extracts key findings, identifies contradictions and organizes by theme. In each case Claude follows the refined method automatically.